`read:plugins` and `write:plugins` can sit on the same Enterprise Admin API key, since a key may carry several scopes. The Plugins API for Claude Enterprise organizations treats the two separately: the write scope grants `POST` and `DELETE` endpoints and no reads. An integration that calls `POST /v1/organizations/plugins` to upload a plugin and then `GET /v1/organizations/plugins/{plugin_id}` to read it back therefore needs both scopes.